The m5-onboard skill, which flashes M5Stack ESP32 devices as part of the cwc-makers plugin, warns Linux users to check permissions before blaming hardware. On most distros, opening `/dev/ttyUSB*` or `/dev/ttyACM*` without sudo requires membership in a group, which the skill gives as `dialout` on Debian, Ubuntu and Arch, and `uucp` on Fedora. Without it, the port-discovery script `detect.py` still finds the port, but the flash step fails with `Permission denied` or `Could not open port`.